**Q: What does `quote-build` do with a declined geometry estimate? And with inferred datums on a confirmed one?**

Both answers come from the geometry estimate contract in the claude-for-manufacturing plugin, where the estimator sets `approval.status` at Gate 3. A status of `declined` blocks rung 3 of the hours ladder for that line, and the ladder runs without it.

Inferred datums behave differently once the estimate is approved. A datum whose `basis` is `inferred` was assigned rather than stated on the drawing, like this one from the contract's example:

```yaml
- { label: B, feature: "long side face", basis: inferred, source_ref: "drawing p1, KC-2 frame; feature not identified" }
```

When `approval.status` is `confirmed`, `quote-build` proceeds with it, because the estimator ruled on it at Gate 3.